An SEO platform has spent a year tuning the prompts it wraps around each Claude request. A large retail client now asks to keep safety data in its own bucket, and the account executive treats it as a simple question of where files live.

Under Enterprise Frontier Safeguards (EFS), in beta for customer traffic, the bucket receives Sealed Safety Data (encrypted copies of prompts and responses) and related metadata. Choosing between a platform-held and a customer-held key and bucket settles two further matters:

- whom a failure of the key or bucket affects
- whether the customer might see parts of the platform's prompts

The SEO company's developer should weigh both before agreeing. Anthropic recommends that the platform hold the key and bucket unless a customer needs their own, and a customer who holds them must be eligible for EFS.